**Finding which events trigger a Claude Enterprise plugin's hooks**

To learn which events a plugin's hooks run on, read the `name` of each entry whose `type` is `hook`; the Plugins API stores the event there. The same slot gives the executable for a `cli` and the manifest key for an `mcp_server`, and none of the three has a `description` (always `null`). Hooks follow `skill`, `mcp_server`, `command`, and `agent` entries and precede `cli`, with each type sorted by name. The list is `components`, which is `null` if it was not recorded.